For Claude Haiku 5.5, the retirement date is stated as "not sooner than October 7, 2027." That wording gives the earliest date on which the model could be retired, and it does not schedule a shutdown for that day. The date falls one year after the model's release on October 7, 2026. The model, called `claude-haiku-5-5` on the Claude API, has the lifecycle status Active (latest). Retirement commitments for all Claude models appear on the Model deprecations page.